Running commands in parallel, feeding one result into the following call, and trimming output to the portion Claude has to read can all happen inside one piece of JavaScript in Claude Code. The experimental feature that provides this is Code Mode, which is off until enabled. The user writes no script: a prompt describing the task is still the input, and Claude produces the JavaScript that performs it. Supported models are Claude Opus 5.5, Sonnet 5.5, Haiku 5.5, Fable 5.2, and later ones.